**Seeing what a team actually does with Claude**

A head of operations at a logistics company has rolled Claude out to forty planners. She knows people use it daily, but she can't say what work gets done, what it costs or where people get stuck. Asking managers for anecdotes has produced only guesses.

Smart reports, a Claude Enterprise feature, fit this need. A smart report analyzes how a team uses Claude and covers four things: the work getting done, what that work costs at list price, where sessions run into friction, and which repeated patterns are worth packaging as shared skills. The feature is off by default, so it must first be turned on in the organization's settings. The results help her understand adoption and plan investment in Claude. They should not be used to evaluate individual performance or make employment decisions.